**How do I edit the config for local MCP servers I imported into Claude Desktop? I can't see a Developer page in Settings.**

In Claude Desktop on third-party (3P), the config file is normally found with **Edit config** under **Settings > Developer**. Without that page, open **Settings > Desktop app**, click **Manage** beside **Extensions**, then click **Edit config** under **Local MCP servers**.

Once you know where the file is:

1. Quit Claude Desktop. An app that is still open can overwrite whatever you change.
2. Open the file in a text editor, fill in the empty environment variable values or correct the paths, and save. The old device's copy of the file has the values.
3. Start Claude Desktop again.